Being a Claude Enterprise organization is the condition for working with RBAC Groups through the Claude API. Before writing a script that removes a group with `DELETE /v1/organizations/rbac_groups/{rbac_group_id}`, a developer should confirm that the organization is on Claude Enterprise, because no other kind of organization is eligible. This availability rule covers the whole RBAC Groups API, including the Delete RBAC Group endpoint listed under beta in the Claude API reference.